**Only pushes to `main` in one repo should reach Claude from GitHub Actions. How do I express that, and where do the service account and token lifetime go?**

All of it goes in the federation rule, the Workload Identity Federation resource that decides which GitHub Actions runs can authenticate to the Claude API:

```json
{
  "name": "gha-main",
  "issuer_id": "fdis_...",
  "match": {
    "subject_prefix": "repo:your-org/your-repo:ref:refs/heads/main",
    "audience": "https://api.anthropic.com",
    "claims": {
      "repository_owner": "your-org"
    }
  },
  "target": {
    "type": "service_account",
    "service_account_id": "svac_..."
  },
  "workspace_id": "wrkspc_...",
  "oauth_scope": "workspace:developer",
  "token_lifetime_seconds": 600
}
```

The `match` object holds the conditions on GitHub's token: subject prefix, audience and extra claims. The service account goes under `target`, and the lifetime goes in `token_lifetime_seconds`, 600 in this example. Replace the organization, repository and ID placeholders with your own values, in the Claude Console wizard or through the Admin API.